**Past replies pull against a new top-level setting**

When the assistant turns in a conversation were all written at one effort level, Claude Fable 5.1 is inclined to keep in line with them. A request that only swaps the top-level effort value therefore steers this model less dependably, and it also risks invalidating some or all of the prompt cache. For Claude Fable 5.1, the better tool is a `system` message that sets `output_config.effort`, known as per-message effort and available in beta.